**This is my first OAuth app, for Zoom Team Chat. I'm assuming I should encrypt the refresh tokens I save and ask only for the permissions I actually need. Have I got that right, and is anything missing?**

You're right on both counts. The team-chat skill of the partner-built Zoom plugin for Claude, in the anthropics/knowledge-work-plugins GitHub repository, gives three OAuth recommendations in its security best practices. Refresh tokens should be stored securely, encrypted at rest, that is, while they sit in storage. Scopes, the permissions your app requests, should follow least privilege. The item missing from your list concerns client secrets: rotate them, meaning replace them with new ones, if they leak.